At which step does the GitHub token for cloning and pushing get supplied in Claude Managed Agents (beta)? It is supplied at session creation, not at agent creation. The agent definition stores the GitHub MCP server's URL, `https://api.githubcopilot.com/mcp/`, without any authentication token. The token travels with the repository that the session mounts, and it is left out of API responses. The field that carries it is `authorization_token` on the `github_repository` resource, shown here in Python:

```python
resources=[
    {
        "type": "github_repository",
        "url": "https://github.com/org/repo",
        "authorization_token": "ghp_your_github_token",
    },
]
```